**Can every organization add GitHub repositories to a Bundle?**

*I'm new to Claude Tag and writing a tool that several organizations will run. Can I count on "add a repo" working for all of them?*

You can't. A Claude Tag Bundle holds lists of GitHub repositories that Claude can use from Slack, and some organizations aren't able to add to those lists. They are called organizations with restricted changes. The Claude Tag API itself is in beta and available to Claude Enterprise organizations only.

Watch for one indirect case. An `owner/*` entry such as `acme-labs/*` covers every repository that Claude's GitHub App reaches in that GitHub organization. Replacing it with the individual repositories you want to keep counts as adding them, so an organization with restricted changes can't do that either.